Questions that depend on recent data and also on real calculation are poorly served by lookup alone or by computation alone. Claude needs one tool to locate up-to-date sources and another in which to analyze and synthesize them, writing Python to process, tabulate or visualize what it found. A side-by-side view of the top five cloud providers' earnings for the current quarter is a typical case. On Claude Platform, the fitting setup gives Claude both web search and code execution, a pairing known as the research agent.